A Walmart report in Feb 2026 covers Q4 FY2026, because the company's fiscal year ends Jan 31; labeling it Q4 2025 or Q1 2026 would be wrong. The case shows why a calendar report date is an unsafe guide to the fiscal quarter, given how many companies run non-standard fiscal years. It appears as the worked example in the Fiscal Quarter Rule of the `earnings-preview-single` skill in the S&P Global plugin.